Benchling appears in Anthropic's customer case study with a short profile. Its industry is given as life sciences, with an additional tag of Beneficial Deployments. The company size is listed as small and the location as North America. The Anthropic product named for Benchling is the Claude Platform, and the partner listed is AWS (Amazon Web Services).